A customer's own application for Enterprise Frontier Safeguards (EFS), if Anthropic approved it too, is unaffected when a platform on Claude Platform removes its eligibility mark from the customer's user profile. Removing the mark doesn't end that approval. As a result, `programs.efs` (`Programs.Efs` in C# and Go) on the user profile can keep its value or regain it. For such a customer, EFS through the platform ends when the platform moves the traffic.